A brewery's production software has a C# console and a Java back end, each listing Claude models with a beta header. Pointing the calls at the beta client isn't the whole fix, because the old imports still bring in the non-beta classes.

In the C# and Java SDKs for Claude API version `2026-10-21`, the non-beta `ModelRetrieveParams` and `ModelListParams` lose their betas members. The beta Models methods take classes with the same names from another namespace. C# replaces `Anthropic.Models.Models`:

```csharp
using Anthropic.Models.Beta.Models;

var page = await client.Beta.Models.List(new ModelListParams { Betas = [beta] });
```

Java replaces `com.anthropic.models.models`:

```java
import com.anthropic.models.beta.models.ModelListPage;
import com.anthropic.models.beta.models.ModelListParams;

ModelListPage page = client.beta().models().list(ModelListParams.builder()
    .addBeta(beta)
    .build());
```

The beta methods return `BetaModelInfo` instead of `ModelInfo`.